Leaving a field unmentioned can either turn it off or preserve it, depending on the operation. For an environment variable credential in a Claude Managed Agents (beta) vault, sending `{"header": true}` at creation sets the missing `body` to `false`. Sending `{"body": false}` to an existing credential affects only the body and does not touch the header setting, because updates merge field by field. Both values belong to `injection_location`, the object that controls which parts of an outbound request receive the secret.